Enabling a requested directory connector for an organization and approving all of the members who are waiting on it take a single call on the Claude platform. The call is a `POST` to the request's path with `/approve` on the end:

```
POST /v1/organizations/connector_requests/{directory_connector_id}/approve
```

It acts on one directory connector at a time and belongs to the beta Connector Requests API, under the name Approve Connector Request.